A spend cap in Claude for Government limits how much one organization can spend from its billing account, the credit and seat pool that funds it. A tenant administrator sets the cap on the organization from the Billing page. The cap is optional. An organization that has none is limited only by the balance of its billing account.